**Which headers a token count call can carry**

Tomasz administers the internal proxy through which his company's teams reach the Claude API. The proxy drops any request header that is missing from its allow list. One team now wants to check the size of its prompts before sending them, and Tomasz has to decide which Anthropic-specific headers to let through.

The call in question is `POST /v1/messages/count_tokens`, the endpoint that counts the tokens in a Message without creating it. It accepts three headers, each an optional string: `anthropic-version`, `anthropic-user-profile-id` and `anthropic-workspace-id`. Tomasz adds all three names to the list, and since each is optional, the proxy doesn't reject requests that leave them out. This call sets only the first, alongside `Content-Type` and `Authorization`:

```bash
curl https://api.anthropic.com/v1/messages/count_tokens \
    -H 'Content-Type: application/json' \
    -H 'anthropic-version: 2026-10-21' \
    -H "Authorization: Bearer $ANTHROPIC_API_KEY" \
    -d '{"model": "claude-opus-5-5", "messages": [{"role": "user", "content": "Hello, world"}]}'
```